**Where the Zoom plugin lists Phone endpoints**

A developer who wants an inventory of Zoom Phone endpoints that mirrors Zoom's official API Hub OpenAPI document can find one in the anthropics/knowledge-work-plugins repository on GitHub. It ships with the partner-built Zoom plugin for Claude, which helps plan, build and debug Zoom integrations. Inside that plugin's rest-api skill, the inventory is the file `skills/rest-api/references/phone.md`, which calls itself authoritative for the Phone product area.